**Total beginner question: I was handed a string starting with `whsec_` for an Anthropic organization webhook. What do I do with it?**

That string is the endpoint's signing secret, and it lets you confirm that an incoming event is authentic. Organization webhooks (beta on the Claude API) deliver events according to the Standard Webhooks specification, and every delivery has three headers: `webhook-id`, `webhook-timestamp`, and `webhook-signature`.

Pick any Standard Webhooks library and use it with the secret to verify the signature on each delivery. Until that check passes, treat the event as untrusted and don't act on it. Store the secret securely, because the API includes it only in the responses that create the endpoint or replace the secret.